**Two approved EFS customers, two different workspaces**

*Acme and Globex are both approved for Enterprise Frontier Safeguards (EFS) on our platform. Acme's data lands in a bucket we run, while Globex insisted on keeping theirs. My router only looks at approval status. Is that enough?*

No, the router also needs to know who holds the bucket. Acme's bucket is held by you, so Acme's Claude API requests go through your workspace with EFS on. Globex holds its own bucket, so Globex's requests go through Globex's linked workspace. In both cases, include that customer's user profile ID in the `anthropic-user-profile-id` header.